**Runbook: replacing or retiring a custom Agent Skill on the Claude API**

Scope: custom Agent Skills, meaning uploaded bundles with a `SKILL.md` file plus supporting scripts or resources. Commands use the Python SDK, with `client = anthropic.Anthropic()`.

**Procedure A: replace the contents and keep the Skill**

1. Confirm that the local folder contains every file the Skill needs. A version is a complete snapshot, so a file absent from the upload is absent from the new version.
2. Open `SKILL.md` and compare its `name` with the Skill's existing name. The two must match.
3. Upload:

```python
from anthropic.lib import files_from_dir

new_version = client.skills.versions.create(
    skill_id="skill_01AbCdEfGhIjKlMnOpQrStUv",
    files=files_from_dir("financial_skill"),
)
```

4. Record `new_version.id`. The API generates it in the form `skver_01AbCdEfGhIjKlMnOpQrStUv`.
5. Point callers at it. In a Messages API request, the `version` field of the Skill's `container["skills"]` entry accepts that ID to select this exact version. Callers that send `"latest"` always get the most recent version, so they pick up the upload immediately.

**Procedure B: retire the Skill**

1. Find every caller, including those pinned to a `skver_...` ID. Deletion takes all versions with it, so a pinned version does not survive.
2. Check with other teams in the workspace. Custom Skills are accessible to the whole workspace, and any API key with access to it can read, use and delete them.
3. Delete:

```python
client.skills.delete(skill_id="skill_01AbCdEfGhIjKlMnOpQrStUv")
```

**Choosing between them:** Procedure A fits changed instructions or scripts. Procedure B fits only a Skill whose entire version history is no longer wanted.